**Q: The agent in my Slack × Claude Managed Agents quickstart answers questions fine, but I want it to actually do things in Slack or GitHub. How do I wire that up?**

Use the MCP tools extension, for example with Slack or GitHub MCP, which lets the agent act and not only reply. It takes three pieces:

1. Add `mcp_servers` and `mcp_toolset` to `agents/slack-assistant.md`.
2. Create a `vaults/<name>.yaml` file for the credential. `ant apply` manages vault files from ant 1.34.
3. Set `vault_ids` on the session.

The exact field shapes come from the `/claude-api` skill's `shared/managed-agents-*.md` docs, where the quickstart's CLAUDE.md directs Claude to look.